A freelance consultant uploaded his `marketplace.json` to a web server and sent clients a direct link to it. Their Claude Code fetches the catalog, but the plugins listed as `./plugins/formatter` can't be found.

A direct link to the file is a `url` marketplace source. With that type, Claude Code fetches only `marketplace.json` and none of the folders around it, so a relative plugin path can't resolve. The fix is to give each plugin an object source that names where the plugin lives, such as `github` or `git-subdir`:

```json
{
  "name": "formatter",
  "source": { "source": "github", "repo": "your-org/formatter" }
}
```

When a plugin is one subdirectory of a larger repository, a `git-subdir` source with `url` and `path` fields does the same job.